Ingrid, a finance analyst at a survey-analysis company, is asked to build a dashboard showing what each client pays Anthropic for Claude usage through the company's product.

With linked billing (beta), where clients link their Claude Console organizations and Anthropic bills them directly, that number isn't available. The platform sees each customer's usage and what it costs the platform, but never what the customer actually pays. Ingrid can select a customer on the User profiles page in the Console, where the spend shown is only what her company paid on that customer's behalf. She can also group results by `user_profile_id` in the Usage and Cost Analytics API, also in beta. On its cost endpoint, `amount` is 0 for customer-paid requests, and `list_amount` is the cost at list price, whoever pays.